# Annotated commit log: six fixes to reach a valid `fallbacks` request

A developer added server-side fallback to a Claude API integration. The feature is a beta that retries a refused request on another model, and each commit below cleared one 400 `invalid_request_error`.

**1. `send the fallback beta`**
Error: `fallbacks: Extra inputs are not permitted`. The request had no accepted `server-side-fallback` beta.

**2. `bump beta to 2026-07-01`**
Error: `fallbacks: Input should be a valid array`. The first commit had used `server-side-fallback-2026-06-01` with `"default"`. Sending `server-side-fallback-2026-07-01` would have avoided both errors, and a list would also have fixed this one.

**3. `wrap model name in a list`**
The same array error returned when the value became a model name in quotes. No string other than `"default"` is accepted.

**4. `drop repeated fallback`**
Two entries resolved to the same model, which produced ``duplicates an earlier entry in the fallback chain.`` One was deleted.

**5. `strip request-only field from entry`**

```text
fallbacks.{index}: '{field}' is not a supported field. Supported: model, max_tokens, output_config, speed, thinking.
```

Those five names are the whole set for an entry.

**6. `move between_tools to top level`**
The entry had been written this way:

```json
{ "model": "<permitted-model>", "thinking": { "type": "between_tools" } }
```

An entry can't use that type. It moved to the request's own `thinking`, though another type on the entry would also have passed.

One error never appeared but got a handler anyway: ``the effective fallback request for '{entry}' is invalid with `fallbacks[].{field}` overridden: {reason}``. It signals that the request is invalid for that model once the entry's settings apply, and `{reason}` describes the correction.